An identifier that still resolves does not make a company a usable starting point for a funding search. Convoy shows this: past rounds can be retrieved, yet it closed in October 2023 and will produce nothing new. Acquisitions rule out two others, BeReal (bought by Voodoo, June 2024, and now a subsidiary) and Shockwave Medical (bought by Johnson & Johnson, May 2024, and without independent rounds as a subsidiary). All three are listed as excluded seeds in the S&P Global funding-digest skill's Sector Seed Companies Reference.